AirOps benchmarks models against an internal quality framework that balances structure, accuracy, information gain and discoverability. According to Anthropic's case study on the company, Claude consistently scored highest on the dimensions that matter most for marketing content. CEO Alex Halliday singled out the Claude Opus model, without naming a version: "Opus consistently outperformed on what matters for marketing: natural writing, instruction following, and voice consistency across long-form content."